**How can I tell what job an EFS review session was doing?**

*One review role writes cases, reads our responses and deletes files. If all of that shares a role name, how do I tell the sessions apart in AWS logs?*

Look at the source identity in AWS CloudTrail. With an Enterprise Frontier Safeguards (EFS) customer-held Amazon S3 bucket, Anthropic labels each session of the review role (`anthropic-efs-${RoleDigest}-review`) with an STS source identity naming its job, and CloudTrail records the label.

The role's trust policy in the CloudFormation template accepts three values:

```yaml
sts:SourceIdentity: [anthropic-efs-review-cases, anthropic-efs-review-responses, anthropic-efs-review-removal]
```

A session recorded as `anthropic-efs-review-removal` is the only kind that can delete. The other two labels name different jobs, though each holds all the role's other grants.